A greenhouse-monitoring assistant receives long sensor readouts pasted in by growers. Its developer wants to delay summarizing as long as possible, reasoning that the history shrinks the moment the summary request is sent.

With background compaction, a Claude API beta using the header `compact-2026-09-04`, the history does not shrink at that moment. The summary is written while the conversation continues on its full history, and nothing is removed until the returned compaction block is swapped in. Every turn that arrives during the wait is added on top of all the original messages.

The compaction request therefore has to start while the context window still has room for those extra turns. For the greenhouse assistant, where one pasted readout can be large, the trigger belongs far enough below the limit that readouts arriving before the swap still fit.